**Q: Can I validate an organization's external key from Go, or is `Get` the closest thing?**

There is a dedicated method. The Anthropic Go SDK (anthropic-sdk-go) provides `client.Organization.ExternalKeys.Validate`, which needs a context and the external key's ID as a string, with no params struct. Although it takes no body argument, the request is a POST, sent to /v1/organizations/external_keys/{external_key_id}/validate. Its result type is `*anthropic.OrganizationExternalKeyValidateResponse`, returned together with an error. That differs from `client.Organization.ExternalKeys.Get`, which reads the key with a GET request and returns `*anthropic.ExternalKey`.

```go
// client is your SDK client, externalKeyID is a string
result, err := client.Organization.ExternalKeys.Validate(ctx, externalKeyID)
if err != nil {
	return err
}
// result is *anthropic.OrganizationExternalKeyValidateResponse
```